A junior developer at a logistics company pasted a Claude API key into a public forum post while asking for help. His team lead, Tomasz, wants to know what would stop a stranger from copying that key and sending requests with it from somewhere else.

An IP allowlist, set up in the Claude Console, addresses this case. It is a list of network addresses that an organization approves, and it limits where the organization's API keys work. When a request to a covered service comes from an address outside the list, it is refused. A stranger working from an unlisted address would therefore be turned away from covered services even with the key in hand.

Anthropic, which announced the feature in beta on November 5, 2026, says this makes a leaked key "much harder to use." The refusal applies to covered services only.